Each request from a board game rules referee has two parts: a long rulebook that never changes, followed by one player's dispute, which is never asked again. The developer wants to choose exactly where the reusable part ends, right after the rulebook, so that the one-off question stays outside it.

Explicit cache breakpoints fit. They are one of two ways to enable prompt caching in the Messages API, and a breakpoint marks how far the cached prefix extends. The developer places `cache_control` directly on the content block that holds the rulebook, and the prefix is cached up to and including that block. The other way, automatic caching, uses a single top-level `cache_control` field and lets the system put the breakpoint on the last cacheable block, which best suits growing multi-turn conversations. Explicit breakpoints are the choice when fine-grained control over exactly what gets cached is needed.